An office manager named Grace has a Zoom Team Chat bot that posts supply orders with buttons underneath. Her developer must find out what the server receives when a colleague presses one, and who pressed it.

Zoom sends the `interactive_message_actions` event, which fires when a user clicks a button in a chatbot message. The Team Chat webhook guide in the partner-built Zoom plugin, part of Anthropic's knowledge-work-plugins repository, shows its payload. It holds `accountId`, `toJid`, `messageId` and `userName`, along with an `actionItem` object containing the button's `text` and `value`.

```javascript
{
  "event": "interactive_message_actions",
  "payload": {
    "accountId": "...",
    "toJid": "...",
    "actionItem": {
      "text": "Approve",
      "value": "approve"  // This is what you check
    },
    "messageId": "...",
    "userName": "John Doe"
  }
}
```

From this object Grace's developer gets the clicker's name in `userName` and the chosen button in `actionItem`.